**Encryption keys and Encryption key: two controls on the Data retention page (Claude Platform on AWS)**

**Encryption keys** (plural) and **Encryption key** (singular) both sit on the Claude Console Data retention page, `platform.claude.com/data-controls/retention`, for Claude Platform on AWS. The plural section shows while **Organization** is selected in the dropdown menu at the top of the page, and it is where the Admin role registers AWS KMS keys. The singular control is used after selecting a workspace in that dropdown, and it attaches a registered key to the workspace.